An IT support technician at a design agency, Marisol, has been handed a Zoom access token by a developer who is out for the day. An integration is failing, and she wants to look up from the terminal which permissions the token holds, without touching the application code.

In Zoom OAuth those permissions are scopes, which limit API access. The Zoom plugin's OAuth scopes-architecture guide, part of the partner-built plugin in Anthropic's knowledge-work-plugins repository, gives this command as the API call for getting a token's scopes:

```bash
curl -H "Authorization: Bearer {access_token}" \
  https://zoom.us/oauth/token
```

Marisol replaces `{access_token}` with the real token, which travels in the `Authorization` header as a bearer token. The check is relevant because the same guide attributes error 4711 to a token whose scopes lack one that an endpoint requires.